The "Thinking adds latency" sample prompt tells Claude when reasoning is worthwhile. It targets a side effect of large or complex system prompts under adaptive thinking (Claude 4.6 and later models and Claude Mythos Preview): Claude may think more often than desired.

```text
Thinking adds latency and should only be used when it will meaningfully improve
answer quality - typically for problems that require multistep reasoning. When in
doubt, respond directly.
```

Effort can be the better control on some models. On Claude Fable 5.2, for instance, lower the effort level instead of adding this text.